**When an agent thinks too much or too little**

After measuring a Claude API agent that uses adaptive thinking, you may decide that its reasoning takes more tokens than you want, or that the task deserves more reasoning. Keep the existing measurements as a baseline: total output tokens and thinking tokens per turn, taken from each response's `usage`. Then make the adjustment and put the new counts beside the old ones to see how much changed. The control for how much Claude thinks is effort.